**Default value of `attribution.commit` in Claude Code**

`attribution.commit`, the setting for the attribution text on git commits, is unset by default. In that state Claude Code adds this trailer:

```
Co-Authored-By: <name> <noreply@anthropic.com>
```

Here `<name>` is the model name, for example `Claude Sonnet 5`. If a subagent makes the commit, the trailer carries the name of the subagent's model. The name falls back to `Claude` when the exact version can't be confirmed and to `Claude Code` when the model ID matches no Claude model.